# Decision guide: which Claude limit did you hit, and what should you do?

Start by identifying the kind of limit, because the remedies differ.

| | Usage limit | Length limit |
|---|---|---|
| What it controls | How much you can use Claude across all conversations | How long any one conversation can become |
| What it is about | Quantity over time | Depth and complexity of an individual conversation |
| Where it comes from | Your plan's allowance; paid plans have a five-hour session limit and weekly limits | The context window, the information Claude can work with in a single chat |

Verified Ultra accounts have no five-hour limit.

**You reached the session limit or the weekly limit.** Because usage is counted across all your conversations, the remedies concern time, plan or credits.

- *The work can pause.* Wait until the limit resets.
- *You need a larger allowance.* Upgrade your plan. There is no waiting period, since the new plan's limits apply right away.
- *You want to keep going without stopping.* Enable usage credits, and work continues on those credits once the limit is reached. Credits can be purchased on paid plans, including Pro, Max, Ultra, Team and seat-based Enterprise.

**You reached a length limit.** The constraint belongs to that one conversation, and two remedies apply.

- *The chat has simply grown long.* Start a new conversation.
- *The task involves a lot of information.* Use a feature like projects, which lets Claude handle larger amounts of information more efficiently.